**Q: We already have an SEO tool and product analytics. What does the Marketing plugin's `/seo-audit` do with them once they're connected?**

Each has its own job in the keyword research step of the `/seo-audit` skill (Marketing plugin, anthropics/knowledge-work-plugins). Connected SEO tools are used to pull keyword data, search volume, keyword difficulty scores and ranking positions automatically. They also identify the keywords your site currently ranks for and show where it is gaining or losing ground.

Connected product analytics serve as a check against real traffic. The skill has Claude cross-reference keyword targets with actual organic traffic data to validate which keywords are driving visits and conversions.